A construction company opens a new site office, and its planner, Ines, logs in to Claude from Excel there. The add-in shows "Couldn't load your organization's settings".

This message in the Claude for Microsoft 365 add-in means it couldn't get the Enterprise Admin Console settings from `api.anthropic.com`. Ines selects "Try again" first. If that fails, her admin checks three things:

- The network allows `api.anthropic.com`.
- If the company uses IP allowlisting for Claude, the allowlist includes the public IP address that Ines connects from.
- If the company uses tenant restrictions, the allowed list includes this organization's ID. The ID is the "Value" under "Desktop sign-in" on the console's Connection page.

With the problem fixed, Ines selects "Try again" or signs in again.